A developer wiring Claude Haiku 5.5 into a community garden's text-message reminder service needs one plain string to send to members. The Messages API response in the Python SDK holds its output in `message.content`, which is a series of content blocks rather than a single string.

Each block has a `type`. The answer is read by selecting the first block whose type is `"text"` and taking its `text` value:

```python
client = anthropic.Anthropic()

message = client.messages.create(
    model="claude-haiku-5-5",
    max_tokens=1024,
    output_config={"effort": "low"},
    messages=[
        {
            "role": "user",
            "content": "Write a 1-sentence watering reminder for this plot: [plot notes]",
        }
    ],
)
reminder = next(block.text for block in message.content if block.type == "text")
print(reminder)
```

The generator expression skips any block of another type, and `next` stops at the first match. The block is therefore chosen by its type rather than by its position in the response.